**How do I know my token exchange with the Claude API succeeded?**

*I sent my AWS STS token to `https://api.anthropic.com/v1/oauth/token` with curl and got JSON back. What should be in it? Also, is the expiry a timestamp?*

Look for two fields. When a Workload Identity Federation exchange succeeds (that is, the Claude API accepts your workload's identity token), the response has an `access_token` whose value begins with the prefix `sk-ant-oat01-`. It also has `expires_in`, which is a number of seconds and not a timestamp.

A failure looks different: you can get a `401` `authentication_error` with the message `Authentication failed`. In that case, the authentication history page in the Claude Console shows why the exchange was denied.